Prompts carried over to Claude Fable 5.2 from earlier models need a review, because several of the model's behaviors show up while the calling code stays exactly as it was. The review covers six areas: lines that ask for less thinking, whether long tasks get finished within a turn, what the prompt says about who owns the code, how much text users see during runs of tool calls, how readily work goes to subagents, and style rules such as a hard limit on sentence length.